# Decision guide: will a new MCP App view replace the one that's open?

In Claude on the web and in Claude Desktop, each new tool call to an MCP App opens a new view, meaning a fresh rendered instance of the app's UI. When another view is already open in the side panel or full screen, these questions describe what happens. They assume a conversation that has the side panel, which not every organization or conversation does.

**1. Does the new view support `fullscreen`?** Replacement is possible when it does. A view supports the mode if its `availableDisplayModes` list includes `fullscreen` or if it passes no list.

**2. Is the open view full screen?** The new view can take its place, and the connector that the open view came from doesn't matter. There is a deadline: the new view must send `ui/notifications/initialized` within 15 seconds of when Claude starts to load it. In the MCP Apps SDK, `app.connect()` sends that notification. Reading the `ui://` resource and loading the view both count against the 15 seconds. A late view appears in the conversation, behind the full-screen view.

**3. Is the open view in the side panel?** The new view replaces it only when both views came from the same connector.

**4. Does the new view list `fullscreen` without `inline`?** Such a view is represented by a card in the conversation. If the side panel holds something else, such as a file or another connector's view, the new view waits behind that card.

**5. Where does the replaced view go?** If it supports `inline`, it returns to the conversation, and its `displayMode` changes to `inline`.